Grace hard-coded a menu of commands and output styles into her agent's web front end, and she has to edit the list by hand to keep it accurate. The Claude Agent SDK for Python can supply this information at run time. On `ClaudeSDKClient`, the class that keeps a conversation open across exchanges, the async method `get_server_info()` returns the server's initialization info, including which commands and output styles are available.

Its return type is `dict[str, Any] | None`, so Grace checks for `None` before building her menu from the dictionary:

```python
import asyncio
from claude_agent_sdk import ClaudeSDKClient


async def main():
    async with ClaudeSDKClient() as client:
        info = await client.get_server_info()
        if info is not None:
            print(info)


asyncio.run(main())
```